A follow-up question to Claude is sent together with the earlier exchange. In the beta Anthropic Rust SDK, both the reply and the new user message are added to the existing parameters before the next call. Passing `&params` to `client.messages().create()` borrows the parameters instead of moving them, and the method that adds each turn is `add_message()`.

```rust
let first = client.messages().create(&params).await?;
let params = params
    .add_message(first)
    .add_message(MessageParam::user("Tell me more."));
let second = client.messages().create(&params).await?;
```